**`--effort ultracode` when ultracode is unavailable in Claude Code**

`claude --effort ultracode` normally starts Claude Code at `xhigh` effort with ultracode on, so that Claude orchestrates dynamic workflows for substantive tasks. Ultracode is unavailable when workflows are turned off or when the model doesn't support `xhigh`. In those cases the flag starts the session with ultracode off, at the highest effort level that the model and any effort cap allow, up to `xhigh`.